**Lines or matches: what a `Grep` count measures (TypeScript Agent SDK)**

A number from a counting search in the TypeScript Agent SDK doesn't always use the same unit. If the `Grep` call sets its `multiline` input to `true` and the pattern is able to match a line break, the figure is a number of matches. In the normal case it is a number of matching lines for each file. Setting `multiline` alone isn't the stated condition, since the pattern matters too. This rule applies to results whose `mode` is `"count"` in `GrepOutput`.